A QA engineer is skeptical of arithmetic tests for AI agents. A correct number in the reply, he points out, does not prove that the calculator tool was ever used. He wants to know what the calculator tests in the Claude Agent SDK for Python really check.

According to the SDK's e2e-tests README, each MCP (Model Context Protocol) calculator end-to-end test in `test_mcp_calculator.py` validates four things. First, tools are actually called, which is shown by a `ToolUseBlock` being present in the response. Second, correct tool inputs are provided. Third, expected results are returned. Fourth, the permission system is enforced. The first check answers his objection directly, because it looks for evidence of the tool call in the response. These tests run against the actual Claude API.